"Spend by skill" is a section of Settings > Usage for members on usage-based Claude Enterprise seats, ranking the member's skills by estimated spend. It covers the current month through yesterday, and its costs are estimates, not what the organization is billed. Like the daily spend by product figures, it appears only for organizations on usage-based billing. Both are hidden when the organization has turned off its Member analytics toggle.